Nadia, a marketing analyst, has about 20 tools connected to Claude, some used daily and others once a month. Her colleague Ben has more than 30. They ask each other whether the same loading option suits both setups.

Claude's **Tool access** setting controls how connectors (connected services) load into a conversation, and its recommendations depend on scale:

- For 10–30 tools with mixed usage, the recommended mode is **Auto**, where Claude decides dynamically what to load. That is Nadia's case, and Auto is already the default.
- For 30+ tools or multiple connectors connected, either **On demand** or **Auto** is recommended. Ben can pick between them.

On demand loads connectors only after Claude searches for the relevant ones, so Ben may see an extra step. He can switch modes at any time, per conversation.